# Decision guide: how should Claude Tag get this credential?

In Claude Tag, a connector authenticates the agent rather than a person: Claude holds its own credential for a tool and uses it from Slack channels. Adding one takes the **Owner** role or the **Claude Tag Admin** permission. Choose the route that matches the situation.

| Situation | Route |
| :- | :- |
| A colleague holds the service's secret | Click **Copy setup link for another admin** in the service's connect form and send the link |
| The service is a Google service | Use a service-account key, or sign in with an account made for Claude |
| Claude already has a credential for the service and needs another | Select **Add credential** from the **⋮** menu at the top of the connector's page |
| A member has the tool connected on a personal claude.ai account | It can't be picked in **Add a connector**, though it keeps working in DMs |

**Setup link.** The recipient signs in to your Claude organization and enters the credential there, with no admin role required. The link works for Bearer and Basic credentials without path prefixes, and the credential becomes active only once you approve it.

**Google.** Both options end in the same place: the agent gets one credential with access to the data the channel needs.

**Second credential.** It starts off everywhere. Claude can't use it until you choose its places under **Assign access** on the connector's page.

**Existing claude.ai connectors.** The **Add a connector** dialog shows the services for which Claude can hold its own credential. It is not a list of connectors that your organization or its members set up on claude.ai, so a tool that the whole team should reach through Claude's identity needs its own Claude Tag connector.